In a ski resort's staff dashboard, an agent's "needs your answer" entries sometimes show a time slightly later than the real pause. The developer took the time from a request header that looked like the obvious choice.

A Claude Managed Agents webhook carries two times with different meanings. The `webhook-timestamp` header marks the delivery attempt. Anthropic re-stamps it on every attempt so that a retry still passes the freshness check in the SDK's `client.beta.webhooks.unwrap()`, which rejects payloads more than about five minutes old. On a retried delivery, that header is later than the event.

The moment the event occurred is `created_at`, at the top level of the payload (other fields omitted):

```json
{
  "type": "event",
  "id": "whe_9d5c1f7e...",
  "created_at": "2026-03-18T14:05:22Z"
}
```

The dashboard should display `created_at` and pass the headers, untouched, to `unwrap()` for verification.